Inherited bundles and bundles attached by a channel rule don't apply in a Slack Connect channel, which is a channel your Slack workspace shares with another company. In Claude Tag, a bundle supplies Claude with connectors and repositories, and an inherited one comes down from the workspace or from the **Slack** page under **Claude's access > Channels**. There is one exception to the exclusion: a bundle attached specifically for Slack Connect channels does apply.